A technical writer uses a Go tool in which Claude hunts through a website for pages about rate limits. When the long history gets summarized, she wants to be sure the links collected so far survive.

The Anthropic Go SDK's tool runner lets her steer the summary. `CompactBeforeNextTurn()` schedules compaction, meaning the history is replaced by a summary, and requires the `compact-2026-09-04` beta in `Betas`. It accepts the same config as the `Compaction` field of `BetaMessageNewParams`. The zero value, `anthropic.BetaCompactionConfigUnionParam{}`, means `{"type": "summarize"}`. Her own summarization instructions go in `OfSummarize`:

```go
runner.CompactBeforeNextTurn(anthropic.BetaCompactionConfigUnionParam{
	OfSummarize: &anthropic.BetaSummarizeCompactionParam{
		Instructions: anthropic.String("Keep the page URLs found so far."),
	},
})
```

The `Instructions` string is where she states what the summary should preserve.